What else comes with permission to read conversations? A developer at a wind-farm maintenance company asks this while building a handover page that gathers a departing engineer's Claude Enterprise projects, uploads and Claude Code sessions. She expects to request a separate permission for each kind of content.

A single scope handles all of them. On a Compliance Access Key, the credential that an owner creates in claude.ai for the Compliance API, `read:compliance_user_data` grants reads of:

- user chats and messages
- files and projects
- session metadata and transcripts, from apps such as Cowork and Claude Code
- organization users, user preferences and group members

The handover page needs one key with that scope selected at creation. The reach extends to content from every organization the key covers, including content the primary owner has not seen, so the secret belongs in a secrets manager.